**Clearing an attestation after a refusal**

Clearing an attestation on the Security posture page in claude.ai ends the refusal caused by a comment that the organization cannot see. It does so at two costs: the hidden comment is deleted, which cannot be undone, and an attestation still in effect ends. Clearing might not end the other message, "This attestation may have a comment that couldn't be loaded." That message can still be on every attestation after the clear.